**The trailing-run strip and its exception**

The trailing-run strip is the normal way to retry after the Claude API returns a 400 from the preserved-thinking check, which verifies replayed thinking on models such as Claude Fable 5.1. It removes the rejected thinking block plus all thinking that follows, and leaves earlier thinking in place. Two kinds of history need more: one holding `role: "system"` messages, and one with two same-role messages in a row. For either of those, the retry strips every thinking block.